A coffee roaster's developer wrote a preprocessing step that converts each green-bean bill into key-value pairs before Claude sees it, and that step fails more often than anything else in the pipeline.

Anthropic's invoice example for structured outputs, where Claude's response follows a schema sent with the request, has no such step. The bill is plain text, placed in a single user message after the brief instruction "Extract invoice data from:". With the Anthropic Python SDK:

```python
invoice_text = """
Invoice #12345
Date: 2024-01-15
Customer: Acme Corp
2 widgets at $150.00 each
1 setup fee at $200.00
Total: $500.00
"""

response = client.messages.parse(
    model="claude-opus-5-6",
    max_tokens=4096,
    output_format=Invoice,
    messages=[
        {"role": "user", "content": f"Extract invoice data from: {invoice_text}"}
    ],
)
```

`client` is `anthropic.Anthropic()`. Field names and types are absent from the message because they live in `Invoice`, a Pydantic model passed as `output_format`, with declarations such as `invoice_number: str` and `total_amount: float`.